# How to Research an MCP Server Before Writing Code

Anthropic's mcp-builder skill divides the work of creating an MCP (Model Context Protocol) server into four main phases and begins with Deep Research and Planning. That phase runs through four steps, and the last three involve reading documentation.

**Step 1: Understand modern MCP design.** This step covers API coverage, tool naming, context management and error messages.

**Step 2: Study the MCP protocol documentation.** Find relevant pages through the sitemap, then fetch each one with a `.md` suffix to get markdown:

```
https://modelcontextprotocol.io/sitemap.xml
https://modelcontextprotocol.io/specification/draft.md
```

Review the specification overview and architecture, the transport mechanisms (streamable HTTP and stdio), and the definitions of tools, resources and prompts.

**Step 3: Study the framework documentation.** For v2 of the TypeScript SDK, load the README with WebFetch; the second address is the full docs index:

```
https://raw.githubusercontent.com/modelcontextprotocol/typescript-sdk/main/README.md
https://ts.sdk.modelcontextprotocol.io/v2/llms.txt
```

The README on the `v1.x` branch is for v1 projects only:

```
https://raw.githubusercontent.com/modelcontextprotocol/typescript-sdk/v1.x/README.md
```

Python work uses the Python SDK README instead:

```
https://raw.githubusercontent.com/modelcontextprotocol/python-sdk/main/README.md
```

**Step 4: Plan the implementation.** Read the API documentation of the service being integrated, using web search and WebFetch as needed, and identify its key endpoints, authentication requirements and data models. Then list the endpoints to implement. The skill says to put the most common operations first and to prioritize comprehensive API coverage.